Folding a subagent into a main agent, so that it becomes a skill and tools, already removes the rules and descriptions that named that subagent, and the removal is scored together with the fold. Some system prompt text belongs to no single fold and survives: lines written for an older model, rules that contradict each other, and ordering rules between agents that no longer exist. Clearing those leftovers is the job of "Shrink the system prompt" in Step 5, Upkeep, of Anthropic's single-agent-loop-kit repository.